**What channel removal deletes in Claude Tag, and what it leaves**

In the Claude Tag API, a beta for Claude Enterprise organizations, removing a Slack channel erases what Claude Tag holds about it. The scope is wide but not total.

Configuration goes first on the list. The channel's stored settings are deleted, along with its Bundle attachments. Only the attachments are affected: the Bundles and their contents survive. Configuration that the API never displays is deleted as well, for example the channel's own lists of plugins, skills, and channel managers.

Activity data follows. Claude Tag sessions and their transcripts are deleted, and running sessions get no exemption. So is the channel's memory, meaning what Claude keeps about the channel between sessions. Routines, which are scheduled tasks, are deleted, as are artifacts published from the channel.

Several kinds of data can outlast the removal:

- certain sessions that were restarted or expired, with their transcripts
- artifacts now owned by a person, or published before the channel received its current ID
- workspace notes that Claude saved from the channel
- files on the organization's self-hosted runners
- memory and other data belonging to a channel shared across an Enterprise Grid

Deletion also happens at two speeds. Settings and Bundle attachments vanish immediately, while everything else is cleared in the background. Any request that uses the channel's old ID returns `404` from the moment of removal.

None of this reaches into Slack. The Slack channel stays as it is, unarchived and with every message intact. The API operation matches the removal that an organization owner makes in claude.ai.